A consultant has three clients this quarter: a bank reviewing its capital buffers, a fund manager, and an insurer. She would like one tool in Claude that touches the rules for all three, and she needs to compare its scope with her engagement list.

The `pyvar-regulatory` skill, included in the Pyvar Regulatory plugin, is a candidate. According to its Claude marketplace listing, the skill's functions cover Basel III/IV ratios and the output floor, ICAAP/SREP Pillar 2, FRTB, MiFID II, EMIR/SFTR, AIFMD/UCITS/Solvency II, and CRR2 buffers. That description is more detailed than the plugin's headline, which leaves out SFTR, AIFMD and UCITS. She can match each client's topics against the longer list at claude.com/marketplace/plugins/pyvar-regulatory. The skill runs pyvar's 30 regulatory-capital functions on the live pyvar.com API.